**Writing a checklist in the right order**

An elementary school principal has three staff volunteers who will lead AI sessions for their colleagues. He wants to give them a checklist to tick off, but his sticky note just says "intro, slides, workbook, something else", and he is unsure of the sequence.

The volunteers are taking "AI Fluency for pK-12 Train the Trainer", a four-lesson course on Claude Academy (academy.claude.com); pK-12 covers pre-kindergarten through grade 12. His checklist can copy the course order exactly:

1. Introduction: From learner to trainer
2. How to use the kit
3. Deck and facilitator guide
4. Learner workbook

The item missing from his note is "How to use the kit", which comes second, before the deck. "Learner workbook" is the last lesson. On the page for lesson 3, the "Previous lesson" link leads to "How to use the kit" and "Next lesson" leads to "Learner workbook".